**Q: Isn't Claude Platform on AWS just another name for Bedrock? I figured AWS's data retention policy covers both.**

They are different platforms, and they differ on exactly this point. Claude Platform on AWS follows the data retention policy of the first-party Claude API (`api.anthropic.com`), with Anthropic as the data processor. On Amazon Bedrock, the cloud provider holds the data processor role, and Bedrock's own data retention and compliance documentation describes the controls.

In practice, a team on Claude Platform on AWS should read Anthropic's Claude API retention policy to learn how its data is handled. A team on Amazon Bedrock should read Bedrock's policies. Confirm which product you are calling before you choose which policy to review.